A help desk technician at a nonprofit tries to prepare last year's fundraising channel in Slack for Claude and gets a 404. He typed the path correctly, so he is puzzled about what was not found.

The call he made is the one in the Claude API's beta Organization endpoints that sets a Slack channel up for Claude Tag:

```
POST /v1/organizations/claude_tag/slack_channels
```

Before a channel is set up, Claude's Slack app confirms three things with Slack: the channel is in the workspace, the channel is not archived, and the channel is visible to the app. A channel that fails the confirmation returns 404. The technician should therefore check each condition for his channel. Since it belongs to a campaign that has ended, whether it was archived is a sensible first thing to look at, followed by its workspace and its visibility to the app.